**Q: Do I have to put a spending cap on an app linked to my Claude Console organization? What values work, and what happens when it runs out?**

Spend limits for linked billing (beta) are optional, with one exception: an app that is still in testing needs a limit of $50 or less. Limits are monthly and in US dollars. Enter a whole-dollar amount starting from $1, or enter $0 to refuse every request from the app.

After the app reaches its limit, its requests are refused until you raise the limit or the month resets on the 1st (UTC). You set these limits on the Linked platforms page in the Claude Console.